Tracing Claude Haiku from version 3.5 through 4.5 to 5.5 takes three documents. The starting point, https://www-cdn.anthropic.com/c7822cdc35ad788ec87e14b3a9d45010f1f86c38.pdf, covers Claude Haiku 3.5 together with Claude Sonnet 3.5 and is titled Claude Haiku 3.5 and Sonnet 3.5 System Card. The two later versions each have a document to themselves: https://www.anthropic.com/claude-haiku-4-5-system-card opens the Claude Haiku 4.5 System Card, and https://www.anthropic.com/document/claude-haiku-5-5-system-card, which has an extra `/document/` segment, opens the Claude Haiku 5.5 System Card.